The Agility CMS listing in the Claude marketplace suggests six uses for its MCP server, which connects AI assistants to a user's Agility instances. A user can scaffold content models from a spec, compose landing pages from a brief, or audit cross-locale content. The server can also be used to generate TypeScript types from the user's schema or migrate spreadsheets into product catalogs. The last suggestion is to build a Next.js site with its content models in a single conversation.